Three organization setups keep Claude Cowork users on the earlier kind of artifact: zero data retention (ZDR), customer-managed encryption keys (CMEK), and a HIPAA-ready configuration. The general change of August 19, 2026 made new Cowork artifacts behave like any other Claude artifact. Members of an organization with one of those setups continue with live artifacts, the name for the type that Cowork produced before that date.